**Reading a grader's score**

A poor or incorrect response from Claude earns a 1, a response with definite room for improvement earns a 4, and a perfect answer with nothing left to improve earns a 10. These reference points belong to the 1-10 scale typically used by the grader, the step that rates response quality, in the prompt eval workflow taught in the Claude Academy course on Claude with Amazon Bedrock.